**Worked Example: A Settings Form with Tseha Connected**

A developer asks Claude to build a settings form for a web project. The developer's organization uses Tseha, a Claude marketplace listing that delivers an organization's development standards to Claude. According to Tseha's listing, Claude queries Tseha for live, organization-specific information before it writes any code, instead of guessing component names, props or design values from training data. The form raises three questions, and Tseha provides a kind of information for each.

*Which packages may the form import from?* Tseha's package definitions state which component packages are assigned to a project. The listing gives the purpose as making sure that imports always come from approved sources.

*Which components exist, and how are they used?* Tseha holds the full list of UI components in the organization's design system, each with its import path and usage context. For any component chosen for the form, a complete spec is available. It covers props (the inputs that the component accepts), variants, examples and anti-patterns (usages to avoid).

*How should the form be styled?* Design tokens are the named visual values of a theme, and Tseha provides five kinds: colors, typography, spacing, radius and shadows. They are there so that styling uses the organization's real theme values instead of hardcoded ones. For this form, the gap between fields would come from a spacing token and the rounding of corners from a radius token.